# Comparing lighter and stricter keys in Claude Code managed settings

Claude Code's managed settings, the policy that an administrator applies over developers' local configuration, often give two strengths of control for one area. The comparisons below show what each key changes.

**Permission rules.** Listing tools and commands in `permissions.allow` and `permissions.deny` sets organization rules. Those arrays merge entries from lower-precedence settings, so developers can extend the lists but can't remove managed entries. The stricter step is permission lockdown: `allowManagedPermissionRulesOnly` limits which rules from developers' settings count, and `permissions.disableBypassPermissionsMode` takes `--dangerously-skip-permissions` away.

**Permission modes.** With `permissions.defaultMode`, terminal sessions begin in the mode you choose rather than the built-in starting mode. With `permissions.disableAutoMode`, auto mode is removed.

**Models.** On its own, `availableModels` determines which models the picker shows. The auto-selected default model is constrained when `enforceAvailableModels` is added. Effort has its own ceiling in `maxEffortLevel`, which can apply to all models or to each model separately and holds on every provider.

**Background agents.** `processWrapper` leaves agent view on and places a required corporate launcher in front of the background-agent supervisor, its workers, and the other covered background processes. `disableAgentView` shuts the feature off, which covers `claude agents`, the `--bg` flag, the `/background` command, and the on-demand supervisor.

As an example, a platform team that permits background work but requires its own launcher would choose `processWrapper`, while a team that doesn't want developers using `claude agents` or `/background` would choose `disableAgentView`.